**For Claude API trace export, I assume the endpoint field wants the full path ending in `/v1/traces`. Is that right?**

No, leave that suffix off, because the Claude API adds `/v1/traces` itself. In an OpenTelemetry destination, the setting that says where the API delivers spans, the **OTLP endpoint URL** field takes the base HTTPS URL of your observability platform's OTLP/HTTP endpoint.

A path prefix is allowed, so this value is valid:

```
https://gateway.example.com/otlp
```

The URL must also use a hostname. An IP address doesn't qualify. One exception affects where spans go: if you fill in the optional **Traces endpoint URL** field, the API uses that URL instead.